An organization using Claude Code Review or PR Steward can give every repository the same monthly limit at once, and the amount isn't divided among them: each one receives all of it. Any repository with its own limit uses that value instead. After its field is cleared and **Save** is clicked, it falls back to the default, provided one exists. The default is entered in Claude Ship settings, below the **Repositories** table, in the **Monthly spend limit per repository** row.